After a department move, an IT administrator at a university has three chores. He needs to look up the details of one seminar room, correct the details of another, and remove a third room that was converted into storage.

All three use the same path in the Zoom Rooms API, `/rooms/{roomId}`, where `{roomId}` identifies the room. The Rooms reference in the Zoom plugin for Claude (`anthropics/knowledge-work-plugins`) lists them under the base URL `https://api.zoom.us/v2`:

```
GET    /rooms/{roomId}   getZRProfile        Get Zoom Room profile
PATCH  /rooms/{roomId}   updateRoomProfile   Update a Zoom Room profile
DELETE /rooms/{roomId}   deleteAZoomRoom     Delete a Zoom Room
```

He reads the seminar room's profile with `GET`, sends `PATCH` to update the second room's profile, and sends `DELETE` for the storage room. The middle column gives each operation ID. The exact scopes for each operation are on its Zoom API Hub page.